**True or false: four claims about Claude API pricing**

**"You can switch on a free trial from the Claude Console."**
False. Anthropic provides no self-serve trial of the Claude API, and the API has no free tier either. A trial is something that organizations evaluating the API for enterprise use can raise with sales through claude.com/contact-sales.

**"The Batch API discount cancels the prompt caching discount."**
False. The Batch API is meant for tasks that are not time-sensitive, and prompt caching reduces the cost of context that repeats across requests. Each carries a discount, and the two can be combined. One exception concerns Claude Managed Agents: its sessions are stateful and interactive and have no batch mode, so the Batch API discount does not apply to them, while the prompt caching multipliers do.

**"A workload that uses both caching and batching is much cheaper than the same work sent as standard calls."**
True. Applying the two features together yields significant savings compared with standard Claude API calls. The size of the saving has to be worked out for the chosen model, since token rates differ by model and so does the price of a cache read. At standard rates, a cache hit costs $0.20 per million tokens on Claude Opus 5.6 and $0.30 per million tokens on Claude Sonnet 4.6.

**"Pricing questions and trial requests go to the same place."**
False. Further questions about Claude API pricing belong at support@anthropic.com. A request to trial the API as part of an enterprise evaluation goes to Anthropic sales.